**I wrote a stdio MCP server and it needs to know the project directory. I was told only hooks get that variable in Claude Code. True?**

That advice is out of date. Starting with Claude Code 2.1.139 (May 11, 2026), MCP stdio servers received `CLAUDE_PROJECT_DIR` in their environment, matching what hooks get. Your server can read that environment variable directly. The same release also let plugin configs reference the value inside commands, written like this:

```
${CLAUDE_PROJECT_DIR}
```

The change was described for MCP servers using stdio, which is your case. If the variable is missing, run `claude --version` and confirm you are on 2.1.139 or later.